# Clinical evidence compared across four drug pathways

Anthropic's clinical-trial-protocol skill, published in the anthropics/healthcare GitHub repository, describes how much clinical data each FDA pathway for drugs and biologics calls for. The expectations below are the skill's own statements, and the skill disclaims giving medical, legal or regulatory advice. RLD stands for Reference Listed Drug, the approved drug on whose data a later application can rely. PK means pharmacokinetic.

| Pathway | Product | Clinical data, according to the skill |
|---|---|---|
| ANDA | Generic drug | Bioequivalence studies only: one single-dose PK study, plus a steady-state PK study if applicable |
| 505(b)(2) | Modified approved product | Varies with the change; typically 1 pivotal trial plus bridging studies |
| NDA | New chemical entity | Typically 2 adequate and well-controlled Phase 3 trials; a safety database of typically 1500+ patients for chronic use |
| BLA | Biologic | Similar to an NDA, with points specific to biologics |

A generic needs no efficacy or safety trials because its application rests on RLD data. A 505(b)(2) product sits between the generic and the new entity: RLD safety and efficacy data may be used for some aspects, while bridging work such as bioavailability/bioequivalence (BA/BE) studies, dose-ranging or PK in a new population addresses the change.

Biologics bring four further points. Potency assays are critical, immunogenicity is monitored throughout development, manufacturing consistency has to be demonstrated, and post-market safety studies (REMS) may be required.

After the regulatory research, the skill has Claude search ClinicalTrials.gov for similar trials and tell the user as it does so. From each trial it extracts the design (RCT, single-arm or crossover), phase, sample size, primary and secondary endpoints, duration, inclusion and exclusion criteria, comparator, and status or results.